**A restriction on a Claude API user profile has an expiry time. When it lapses by itself, does that count as "resolved" for webhooks?**

It does. An enforcement action is a restriction or ban on a user profile, and `user_profile.enforcement_action_resolved` marks its end in two situations: Anthropic resolves the action, or the time in its `expires_at` field passes.

A third kind of ending produces no event. When a profile is deleted, its open actions end, yet no `user_profile.enforcement_action_resolved` is generated. Code that waits for a resolved event to close out each action needs separate handling for deleted profiles.

Keep in mind that Anthropic doesn't send this event at present. It is part of the organization webhooks beta on the Claude API, and delivery of user profile events isn't live.